**The rubric proposal I got from `/claude-api build-eval` has a "considered and left out" list. Is that clutter I can ignore?**

Read it, since it's there for you. A rubric proposal for a Claude app's eval should show its work: the criteria being included and also the ones that were considered and dropped, with a line on why. Without that list, you'd be left wondering whether a missing criterion was rejected or never thought of. With it, you can check the reasoning and pull an item back in. If "matches our house style" was dropped as low priority and it matters to your users, say so and have it restored to the rubric.